**Q: We want one broad permission for pulling Zoom Dashboard data on meetings, webinars, rooms, the lot. What does `dashboard:read:admin` actually open up?**

According to the classic OAuth scopes reference in the Zoom plugin for Claude (anthropics/knowledge-work-plugins), `dashboard:read:admin` is described as "View Dashboard data" and has 28 associated APIs. For meetings and webinars it includes List meetings, List webinars, details and participants, participant QoS (quality of service) and QoS summaries, sharing/recording details, and post-meeting and post-webinar feedback. It also lists Get meeting quality scores, client feedback and client meeting satisfaction, List the client versions, Get chat metrics and Get CRC port usage. For Zoom Rooms it covers listing rooms, room details, issues, and the two top 25 issue reports.